**Where the thread ID appears on Managed Agents spans**

The thread that a span belongs to inside a Claude Managed Agents session is recorded as a string under the OpenTelemetry attribute `gen_ai.conversation.id`. Expect gaps when querying by it. On the API side, a Sessions API request gets the attribute only when it's a request to one thread. On the Anthropic SDK side, a span that has no thread goes without it, unless the application supplies a value through the SDK's conversation ID option.